When a Blazor Server, WebAssembly or Hybrid app needs a drop-down/select editor, DevExpress offers the Blazor ComboBox, `DxComboBox`. Work on it can involve binding data synchronously or asynchronously and setting up searching and filtering. The DevExpress Blazor Components plugin in the Claude marketplace handles building and configuring this editor through its skill `devexpress-blazor-combobox`.